Nadia's salon has a new ad drafted, and she is nervous about something going out under her name that she has only seen summarized.

The ad-manager skill in Anthropic's small-business plugin treats that moment seriously. Its Change Playbook calls publishing a new ad the highest-risk action in the skill, because it is public, carries the owner's brand and begins spending money the moment it goes live. Before asking for approval, Claude is told to show the complete ad exactly as it will appear: headline, body, image or brief, destination link, call to action, audience and budget.

The playbook's example approval block for publishing adds these lines to the usual cost lines:

```
Headline:    <exact text>
Body:        <exact text>
Image:       <the Canva asset, or the brief if Canva is not connected>
Goes to:     <exact destination URL>
```

Nadia reads the exact wording and link before answering "Proceed?".